Re-grade everything, quantify the shift, and decide with the user whether the existing rounds still stand: this sequence belongs to `/claude-api hillclimb`, the loop that improves a Claude-powered app against a fixed eval. For example, a developer who corrects the grading criteria for one feature after round three re-grades the baseline and all three variants, measures how far the grades moved, and then settles whether those rounds count. The event that sets off the sequence is a mid-run rubric change.